# Tracing both Messages requests and Managed Agents sessions

A team exporting prompts and responses over OpenTelemetry from two Claude products gets two different retention pictures. Exported content from Messages API requests lives in the API's memory alone until delivery to the destination, so Full content mode remains available under zero data retention. For Claude Managed Agents, enabling tracing leaves data retention as it was, and that product has no eligibility for zero data retention.